**Specification: a config linter for Claude task budget requests**

This linter inspects Messages API requests that set a task budget, the beta advisory token allowance covering a full agentic loop (thinking, tool calls, tool results and output).

| Rule | Level | Reason |
| --- | --- | --- |
| Beta header `task-budgets-2026-03-13` is present | Error | The feature requires it. |
| The model supports task budgets | Error | Only select models do. |
| `task_budget.total` is 20,000 or more | Error | Lower values get a 400 error on all supported models. |
| `max_tokens` is at least 64k when effort is `xhigh` or `max` | Warning | Each request needs room for thinking and acting. |
| `task_budget.remaining` is not recomputed per request | Warning | Each new value invalidates any cache prefix containing it. |

The total is spelled `taskBudget.total` in Java and PHP and `TaskBudget.Total` in C# and Go.

**A rule left out on purpose.** The linter does not compare `max_tokens` with the budget. One is a hard limit on tokens generated in a single request, and the other is an advisory target across what may be many requests. The API imposes no ordering between them, so this Python request passes even though `max_tokens` is twice the budget:

```python
with client.beta.messages.stream(
    model="claude-opus-5-6",
    max_tokens=128000,
    output_config={
        "effort": "high",
        "task_budget": {"type": "tokens", "total": 64000},
    },
    messages=[{"role": "user", "content": "Find and fix the flaky tests."}],
    betas=["task-budgets-2026-03-13"],
) as stream:
    response = stream.get_final_message()
```

**Suppressing the `remaining` warning.** Code that compacts or rewrites history may update `remaining` at the moment it replaces messages. Loops that resend the full history should omit the field, fix the budget on the first request and let the server-side countdown do the tracking, which preserves prompt caching.